Access to raw screen share data in the Zoom Meeting SDK for Windows depends on raw recording being started, according to the share capture example in the partner-built Zoom plugin from Anthropic's knowledge-work-plugins repository. That step therefore precedes creating a renderer or subscribing to a user. A return value other than `SDKERR_SUCCESS` ends the attempt with "Failed to start raw recording: " and the error code.

```cpp
SDKError err = g_recordController->StartRawRecording();
```

The method involved is `StartRawRecording()`, which belongs to `IMeetingRecordingController`, the type that `g_recordController` points to.